**We left `version` out of our Skill entry in the Claude Messages API, figuring it would stick to whatever existed when we deployed. A teammate uploaded a change and production shifted. What happened?**

Leaving `version` out doesn't freeze anything. For Agent Skills (folders of instructions, scripts and resources listed in the `container` parameter), an omitted `version` behaves the same as `"latest"`: requests use the Skill's newest version. Once anyone in your workspace uploads a new version, your production agents run it immediately.

That behavior is what you want in development, where picking up each new version automatically helps you iterate. A Python example:

```python
container = {
    "skills": [
        {
            "type": "custom",
            "skill_id": "skill_01AbCdEfGhIjKlMnOpQrStUv",
            "version": "latest",
        }
    ]
}
```

In production, replace `"latest"` with a specific version ID.